Kwame, an administrator at an online retailer, tries to retire an identity provider that his team has replaced. His token has the right scope and the ID is correct, but the Claude API answers with HTTP 400.

One defined cause fits his case. The Archive Federation Issuer endpoint, `POST /v1/organizations/federation_issuers/{federation_issuer_id}/archive`, rejects a request with 400 if any live federation rule still references the issuer. A federation issuer is a registered external OIDC identity provider, and a live rule is one that has not been archived. A single such rule is enough to block the call.

Kwame should look for non-archived federation rules that point to this issuer. He then archives them, or recreates them against another issuer, and repeats the request with an OAuth access token that has the `org:admin` scope. Admin API keys are not accepted.